A call to the bash tool or the wait tool in the Claude Messages API takes a single final result, sent after the tool finishes. Async behavior, meaning a `tool_result` with `status: "running"` or a later result for the same call, is reserved for custom tools. If such results were sent for a non-custom tool, collapse them into one final result in `messages`. Until then, the request fails with status 400 and the text `only when the call's tool is a custom tool that the request defines`.